**Q: I misplaced a key's value. I figured I could list the organization's keys through the API and copy it from there. Which field has it?**

The example response for the Claude API's List API Keys endpoint, `GET /v1/organizations/api_keys`, has no field with the complete key value. The key shows up there only in shortened form, under `partial_key_hint`:

```json
"partial_key_hint": "sk-ant-api03-R2D...igAA"
```

That hint has some leading characters, an ellipsis and a few trailing characters, with the middle left out. The `id` field in the same object is not the key value either. It holds an object ID such as `apikey_01BcDeFgHjKmNpQrStUvWxYz`, the kind of ID used as a pagination cursor.